Diego's script groups Claude Code activity by each developer's email address. It ran fine for weeks and now crashes on a few records that contain no email at all.

Those records belong to API keys. In the Claude Code Usage Report, the beta Claude API endpoint `GET /v1/organizations/usage_report/claude_code`, every record has an `actor` field identifying who performed the Claude Code actions, and it takes one of two shapes. A user looks like this:

```json
{"type": "user_actor", "email_address": "user@example.com"}
```

An API key looks like this, with a name invented for illustration:

```json
{"type": "api_actor", "api_key_name": "build-server-key"}
```

Diego changes the script to read `actor.type` first. For `"user_actor"` it groups by `email_address`, and for `"api_actor"` it groups by `api_key_name`, the name of the key used to perform the actions.